A factory's network administrator keeps a proxy on the internal network and wants Claude to use it. The internal name is refused, so is the IP address, and he hopes that skipping the connection test will get it through.

It won't. In Claude Tag's **Federated agent access**, the console can't register a private address even with the connection check skipped. Neither a gateway address nor an authorization server's token endpoint can be any of these:

- an IP address ("Enter a host name, not an IP address.")
- a private-network name ("That host name only works inside a private network. Enter a host name that is reachable from the internet.")
- an Anthropic-owned host
- a host that cloud providers use for token exchange

He needs to enter the public address the service answers on, for example `https://gateway.example.com` for a gateway or `https://auth.example.com/oauth2/token` for a token endpoint.